An email reply tool can drop its `recipient_list` and `cc_list` parameters if it finds the participants in the original thread itself and presents them to the user as pre-filled values. The Python signature then needs very little:

```python
def reply_to_email_thread(
    thread_id: str,
    content: Optional[str] = ""
) -> None:
```

This also removes the ambiguity over whether an empty list means "no recipients" or "use defaults". The technique relies on MCP elicitation (on-demand requests for user information) with default values, and it is the real-world example in the Model Context Protocol proposal SEP-1034, created on 2025-07-22 and now Final.